# Memo to workspace administrators: which settings reach running agents

Two workspace settings affect where Claude Managed Agents sessions are served: the default inference geo and the allowlist `allowed_inference_geos`. Which one matters to an agent depends on whether its `model` object carries an `inference_geo` pin, for example `{"id": "claude-opus-5-6", "inference_geo": "us"}`.

**Changing the default.** Agents with no pin pick up the default per request, as it stands when each model request is served. A new default therefore reaches their sessions at the next model request. Sessions with a pin keep the same geography from start to finish, whatever the default becomes.

**Narrowing the allowlist.** The platform compares a pin with `allowed_inference_geos` on three occasions:

1. when someone saves the agent,
2. when an application creates a session from it,
3. on every turn that the session serves.

The third check is the one that surprises people. If `"us"` is taken off the list, an agent pinned to `"us"` can no longer start new sessions, and its sessions already in progress refuse any further turns. A pin that was valid on the day it was saved earns no exemption. Pins are never grandfathered, because workspaces rely on them for compliance.

**Multiagent setups.** A coordinator agent works with a roster of member agents, and the group has to be uniform in geography. Either the coordinator and each member hold the same `inference_geo` value, or none of them has one. When a team moves a coordinator to another geography in response to an allowlist change, it has to move every roster member as well.